**Q: What's a "canary" in the context of running evals on a Claude app, and when do I need one?**

It is a run of one eval case, done just before the full pass of a hill-climbing round (one cycle of changing the app and re-running a fixed eval). You need it when the pass will be unattended or expensive.

Look at the canary's error and latency profile and compare it with the baseline's, the baseline being the run of the app before any changes. A degraded profile means you hold the round instead of burning it. The check costs a single case, against a pass that costs the entire set.